`exp` and the rule's `match` block are two checks that a JWT can fail in Workload Identity Federation on Claude Platform, each ending in `401 authentication_error`. An `exp` more than 30 seconds in the past is outside the skew window: confirm that the identity provider projects a fresh token and that the SDK rereads the token file. A verified JWT can still miss the `match` block, so decode it and compare each claim. `subject_prefix` is case-sensitive, and `audience` requires an exact element match.